**Three grant tests passed, the last one didn't, and I've since corrected the rule. My sessions are still open. Can I retry in those?**

No. Open new sessions, and start over from the first test. For workload authorization grants, the beta feature through which a self-hosted Claude Managed Agents server obtains an OAuth token per agent, one failed test invalidates the run. Fix the cause, wait 5 minutes, and then repeat every test in order: the session with only the grant's vault, the session with no vault, the agent that the authorization server doesn't know, the scope that the agent can't have, and the log check. Agents shouldn't rely on the grant until that complete rerun passes.